A release is close, and Marcus, a frontend developer, wants quicker turnaround from Claude in one Slack thread where he is fixing last-minute bugs. In his terminal he would type `/fast` in Claude Code, but he is working in Slack.

The counterpart in Claude Tag, Anthropic's Slack app, is a message that turns on fast mode:

```text
@Claude !fast
```

It applies to one thread, so Marcus posts it in the thread where the bug fixes are happening. There is a prerequisite he can't skip: an Owner has to allow fast mode first. Until an Owner has allowed it, `@Claude !fast` isn't available to him, and his next step is to ask an Owner. After that, he turns it on thread by thread as needed.